`CLAUDE_CODE_MCP_TOOL_IDLE_TIMEOUT` sets an idle timeout, in milliseconds, for MCP tool calls in Claude Code v2.1.187 or later. A call counts as idle while the server sends neither a response nor a progress notification. Once the silence lasts as long as the timeout, the call aborts with an error rather than waiting for the overall `MCP_TOOL_TIMEOUT`. The check covers stdio, HTTP, SSE, WebSocket, and claude.ai connector servers. IDE servers and SDK in-process servers are outside it, and stdio servers were exempt before v2.1.203.

```bash
export CLAUDE_CODE_MCP_TOOL_IDLE_TIMEOUT="600000"
claude
```